List Workspace Rate Limits on Google Cloud (Anthropic managed) lists a workspace's rate limits with a curl request that carries two headers:

```bash
curl https://claude.googleapis.com/v1/projects/$ANTHROPIC_GOOGLE_CLOUD_PROJECT/locations/global/claudeOrganization/invoke/v1/organizations/workspaces/$WORKSPACE_ID/rate_limits \
    -H 'anthropic-version: 2026-10-21' \
    -H "Authorization: Bearer $(gcloud auth application-default print-access-token)"
```

One header sets `anthropic-version` to `2026-10-21`. The other passes a Google Cloud access token from `gcloud` as a bearer token. The URL contains the Google Cloud project, the `global` location and the workspace ID.